Some documents are too big to place in one prompt next to the chunk you want described. In that case, hand Claude only a reduced selection of the document's text. The selection still supplies enough information for meaningful context, and it keeps the prompt from being overwhelmed by the full document. This is the way to handle large documents in contextual retrieval, the chunk-situating technique for retrieval-augmented generation (RAG) from the "Claude with Amazon Bedrock" course on Claude Academy.